**Meeting minutes: Claude API performance planning**

*Attending:* Priya (catalog pipeline), Tomasz (writing assistant), Dana (lead).

**1. Overnight product tagging.** Priya proposed running `/claude-api latency-optimize`, the latency workflow of the `/claude-api` skill, on the tagging job. Dana asked who waits for its responses, and the answer was nobody. Traffic that nobody waits on is better served by `/claude-api cost-optimize` and Batch Processing.
*Decision:* the job moves to the cost track.

**2. Writing assistant prompt wording.** Tomasz reported that the model and effort level are settled and that he wants to tune wording for speed. He suggested starting `/claude-api hillclimb` right away. Dana noted that the workflow answers for the code first: using its Output tokens lever, it identifies where wording can shorten the wait and where it can't, and it offers hillclimb only after that.

**3. Missing eval.** Hillclimb with the goal "Cut latency" tries wordings against the project's eval, and the assistant has no runnable one. The gap has to be handled before any run, and `/claude-api build-eval` is the route offered for it. The profile, the options and proposed diffs don't need an eval and can proceed.
*Decision:* Tomasz runs `build-eval`.

**4. Budget.** Priya asked whether leaving questions open would either stall the work or trigger charges. Dana said it does neither. For an ordinary open decision, the workflow states a default and starts, so reading, fetching and profiling go ahead. Money is the exception, with a default that is always "nothing billed".
*Decision:* no budget is named until a priced request arrives.

**Actions.** Priya starts `cost-optimize` for tagging. Tomasz brings the wording analysis and the new eval to the next meeting.